A robust approach to child safety in a product built on Anthropic's API(s) combines the organization's own safety features with any technical measures Anthropic offers, because Anthropic's measures, while helpful, are not infallible. Anthropic may make such measures available to tailor the product experience for certain end users, minors among them. One example of what it may provide is a child-safety system prompt.